A customer success manager who has just moved into an expansion role must phone a contact she has never spoken to, and she wants to know what to say first, next and last. The call script in the Common Room plugin's compose-outreach skill assigns a job to each of its three parts. In the Opening, she states her name and company and then references the specific hook, the particular thing that prompted her call, immediately. In the Value Bridge, she explains why the call is worth the contact's time right now and ties that to a concrete outcome. The Ask is single, specific and low-friction. The skill's formats guide offers this example of one: "Do you have 15 minutes to explore if that's relevant?" The guide treats the script as a guide and not as text to read word for word.